**Must the first call finish before the other 49 can reuse its cache?**

*Fifty questions over one long document, Claude API, prompt caching on. Right now I wait for the complete first answer, and it's slow.*

You're waiting longer than needed. A cache entry becomes readable once the first response begins streaming, so the signal to watch for is the first streamed token. The sequence for a fan-out of N requests that share a prefix is:

1. Send one request.
2. Await its first streamed token, not the full response.
3. Fire the remaining N-1 requests.

Your other 49 calls then read the entry that the first call just wrote. Don't drop the wait altogether: sent all at once, the 50 requests would each pay full price.